**Migration plan: turning a repeated PDF prompt into an Agent Skill**

A team pastes the same long PDF-handling guidance into conversation after conversation. An Agent Skill replaces that habit with a directory on a virtual machine. Skills run in a code execution environment that gives Claude filesystem access, bash commands and code execution, and Claude works with the directory using everyday bash commands.

**Step 1: Create the directory.** Name it `pdf-processing/` and add `SKILL.md` for the main instructions.

**Step 2: Keep the quick start inline.** The body of `SKILL.md` can include code directly, such as this Python text extraction with `pdfplumber`:

```python
import pdfplumber

with pdfplumber.open("document.pdf") as pdf:
    text = pdf.pages[0].extract_text()
```

**Step 3: Move specialized material into neighboring files.** The form-filling guide becomes `FORMS.md`, the detailed API reference becomes `REFERENCE.md`, and the utility script becomes `scripts/fill_form.py`. These bundled files are Level 3 content, which loads as needed.

**Step 4: Link to what was moved.** Claude accesses bundled files only when they are referenced, so `SKILL.md` should point to them. A Markdown link does it:

```markdown
For advanced form filling, see [FORMS.md](FORMS.md).
```

**Step 5: Add the material that never fit in the prompt.** A file uses no context until it is accessed, so bundled content has no practical limit. The team can include comprehensive API documentation, a large dataset or extensive examples, and whatever goes unused carries no context penalty.

**Step 6: Attach the Skill.** On the Messages API, list its `type` and `skill_id` in `container.skills` and include the code execution tool.